**Q:** My manager asked for two things: a spreadsheet of Claude Enterprise spend per cost code, and a cap on what each person can spend. I don't program. Do I need an engineer to call the analytics API?

**A:** Not for the spreadsheet. The spend by project or tag page in claude.ai admin settings (claude.ai/admin-settings/usage/projects) gives you totals or a CSV file without code, for the periods that the page offers. Its totals include tags on chats and sessions as well as on projects.

The cap is a different tool. To set a spend limit on each member, use the Spend Limits API. The Usage and Cost Analytics API's reports by project and project tag (beta, Claude Enterprise only) report usage and cost, and they aren't where member limits are set.